A developer at a property-listing company wants to know how much of Claude's image budget each floor plan uses. She has been guessing from file sizes in kilobytes, and the guesses are useless.

Claude measures images in visual tokens, and the count comes from pixel dimensions. An image costs one visual token per 28×28-pixel patch, with partial patches rounded up in each direction. In Python:

```python
import math

def count_image_tokens(width: int, height: int) -> int:
    return math.ceil(width / 28) * math.ceil(height / 28)
```

A 1325×777 image is 48 patches wide and 28 patches tall, so it costs 1344 visual tokens. She can compare that number with the model's budget: 1568 visual tokens on the standard resolution tier, or 4784 on high-resolution-tier models such as claude-fable-5 and claude-sonnet-5. An image over the limits is scaled down automatically before Claude sees it.